**Preparing a finished round for reporting takes no extra work**

A developer who has just scored a round in the claude-api skill's eval hill-climbing loop might wonder what to assemble for the HTML report. The answer is nothing. The round's ordinary records, namely `summary.json`, `results.jsonl`, the `traces/` folder and the `change.*` files, are exactly the inputs the report builder uses. Running it is the only step left once the eval runner has exited. Whichever script does the build, full (`build-report.mjs`) or lite (`build-report-lite.mjs`), a `trajectory/scores.tsv` file comes out as well.